**`attestation.attested_at` and the three conditions for a Match**

`attestation.attested_at` in a Compliance API Security posture response should equal the `created_at` of the newest stored `attested`, `changed`, or `renewed` activity; compare them as times, not strings. A Match also requires `state` `in_force` and paired statuses:

- activity `completed` with `attested_completed`
- activity `accepted_risk` with `attested_accepted_risk` or `failed_check_accepted_risk`
- activity `control_failed` with nothing

Equal times and `in_force` with unpaired statuses give Look into. Contact Anthropic support once, provided the next run that reads the organization repeats it.